To receive 720p H.264 video of the active speaker at 25 frames per second through Zoom RTMS (live media from meetings, webinars and Video SDK sessions), an app passes an object of numeric values to its SDK client. In the example from the partner-built Zoom plugin in anthropics/knowledge-work-plugins, `contentType: 3` means RAW_VIDEO, `codec: 7` means H.264, `resolution: 2` means HD, and `dataOpt: 3` means the single active speaker. The call that takes this object is `client.setVideoParams` in the `@zoom/rtms` SDK.

```javascript
const client = new rtms.Client();
client.setVideoParams({ contentType: 3, codec: 7, resolution: 2, fps: 25, dataOpt: 3 });
```